A shy greyhound ended up with a parrot's biography on a pet-adoption site. The developer had Claude write bios in bulk and paired the first result with the first animal, the second with the second, and so on.

The Message Batches API, which handles many Messages requests asynchronously, doesn't guarantee that results follow request order. The reliable link is `custom_id`, an identifier that the developer sets on each request. It must be unique within the batch, and a meaningful value makes matching easy. In the Python SDK:

```python
from anthropic.types.message_create_params import MessageCreateParamsNonStreaming
from anthropic.types.messages.batch_create_params import Request

request = Request(
    custom_id="dog-4821",
    params=MessageCreateParamsNonStreaming(
        model="claude-opus-5-6",
        max_tokens=1024,
        messages=[
            {"role": "user", "content": "Write an adoption bio for a shy greyhound."}
        ],
    ),
)
```

When results arrive, the site looks up each animal by the ID, here `dog-4821`, and ignores position in the list.